After signing in to her team's wiki service in the browser, Noor, a technical writer, returned to her terminal expecting a success notice. Claude Code had instead ended with a line containing `claude.ai didn't say whether`, and she could not tell if the link had worked.

Noor had run `claude mcp add --web`, the Claude Code command that adds a remote MCP (Model Context Protocol) server to a claude.ai account as a connector. Two of its messages, `claude.ai didn't say whether` and `Claude Code can't tell if`, stop the command and share one remedy.

First she visits claude.ai/customize/connectors and checks that the connector is connected. Then, in an open Claude Code session, she runs:

```
/reload-plugins
```

That command also reloads connectors. Running `/mcp` afterward lets her check that the wiki connector is listed.